**I'm deploying an MCP tunnel by hand and need the secret it dials in with. How do I get it, and is looking at it logged?**

That secret is the tunnel token. On the tunnel's detail page in the Claude Console, click the eye icon (**Show token**) next to **Token** to fetch it. Then click the copy icon and put the value in the secret store of your tunnel stack, the software running in your network.

Looking at it is logged. Each reveal of the token, and each rotation, is recorded in your organization's Compliance API activity log. If you set up programmatic access instead of the manual flow, the stack fetches the token through the Tunnels API. MCP tunnels on Claude Platform are in research preview.